Lift technicians want their troubleshooting app to show which service bulletin backs each suggestion. The maintenance firm's access to Claude is Microsoft Foundry, and the developer's first sketch uses Managed Agents.

Search results fit the need, but the sketch needs a different API. On Microsoft Foundry, `search_result` content blocks are available for all models through the Messages API, and Managed Agents isn't listed for the feature there. Each bulletin becomes a block in a user message or a tool result:

```json
{
  "type": "search_result",
  "source": "https://example.com/bulletins/door-sensor",
  "title": "Door Sensor Bulletin",
  "content": [{ "type": "text", "text": "Clean the sensor lens before recalibrating." }],
  "citations": { "enabled": true }
}
```

With citations enabled, a model such as `claude-sonnet-5-6` attaches the bulletin's source and title to the text blocks that draw on it. If a tool result contains one `search_result` block, all of its blocks must be that type, and mixing returns a validation error.